**Telling subscription notifications apart on MCP's STDIO channel**

Over STDIO, a Model Context Protocol client has a single shared channel, so notifications from several `subscriptions/listen` subscriptions arrive mixed together. To demultiplex them, the client needs a tag naming the subscription each message belongs to. The design accepted in SEP-2575 (created 2025-06-18; later changes appear only in the current MCP specification) makes that tag mandatory on all notifications of an active subscription. Its value is the original listen request's ID, placed in `_meta` under `io.modelcontextprotocol/subscriptionId`:

```json
{"jsonrpc":"2.0","method":"notifications/tools/list_changed","params":{"_meta":{"io.modelcontextprotocol/subscriptionId":"<original listen request id>"}}}
```